**Q: What is `lam_vm_edr_extension_install_completed`? My Claude Desktop export level is `error`, so I assumed only errors would show up.**

That event goes out at `error` too. Claude Desktop on 3P (third-party deployments) sends `lam_vm_edr_extension_install_completed` to your collector each time the workspace VM reports that an endpoint security (EDR) package installed. It does so at every value of `otlpDesktopLogLevel` except `off`, meaning `error`, `warn`, `info` and `debug`. That key sets the lowest level of the application's own events to export.

To leave the event out, filter on its name. Switching to `off` stops it as well, but at `off` users also cannot rate Claude's responses.